# Zoom error code 300 and the shape of error bodies

Zoom REST API failures return a JSON body alongside the HTTP status. The common-errors reference in the partner-built Zoom plugin for Claude (Anthropic's knowledge-work-plugins repository) describes two shapes. The standard shape has a numeric `code` and a `message`:

```json
{
  "code": 300,
  "message": "Descriptive error message"
}
```

The validation shape uses code 300 with the message "Validation Failed." and adds an `errors` array, in which each entry pairs a `field` with a `message` such as "Invalid field."

Code 300 also appears on a 404 response with the message "Meeting not found.", so the message and HTTP status have to be read together with the number. For that 404, the reference names four possible causes: a deleted meeting, a meeting that expired 30 days after its last use, an invalid meetingId, or wrong UUID encoding.

In the validation case, the field name points to the repair. The reference explains "Invalid field" errors on four common fields:

| Field | Cause | Fix |
|---|---|---|
| `start_time` | Wrong format | Use `yyyy-MM-ddTHH:mm:ssZ` |
| `type` | Invalid meeting type | Use 1, 2, 3, or 8 |
| `email` | Invalid email format | Check email format |
| `duration` | Duration too long | Max duration varies by plan |

No single limit applies to `duration`, because the maximum depends on the Zoom plan. For validation failures in general, three checks are advised: compare each field's format with the API documentation, verify that the required fields were sent, and ensure that a number is sent where a number is expected and a string where a string is expected.